**My understanding is that Tribe AI picks small tasks in a company and automates them with Claude. Is that its approach?**

That is the approach Tribe AI's CTO contrasted with Tribe's own. In Anthropic's case study, Pooja Brown said a lot of companies take little pieces and automate them with Claude, whereas Tribe wants to change a customer's entire development lifecycle, from the minute a meeting finishes to shipping that meeting's outcome to production. She described the business with the line "We're not here to sell AI. We're here to sell outcomes." The outcomes she listed were doing things faster, doing them better, differentiating the company with its customers, and reducing cost.